A configuration for Claude Desktop on 3P may contain `coworkVmIpv6Enabled`, which is the name that releases before Claude Desktop 19.28495.0 use for the setting Enable IPv6 in the workspace VM (macOS and Windows only). The old name has not stopped working, because later versions accept it alongside the new one. The current name of the key is `workspaceVmIpv6Enabled`.